The Phase 0 gate of the `oncall-setup` skill in Anthropic's oncall-kit is the stop that ends the Discover phase. Claude is to post the capability map, which binds capabilities such as logs or pager to real connections, and ask three numbered things: confirm or correct each binding, name any alert channels that weren't discovered, and say how an incident is declared on the team today. The third question is mandatory, because in the skill's words "a guessed declaration convention poisons everything downstream."